`IZoomVideoSDKLiveStreamHelper` is the helper for RTMP live streaming in the Zoom Video SDK for Windows. Other helpers in the partner-built Zoom plugin's class list (anthropics/knowledge-work-plugins) include `IZoomVideoSDKIncomingLiveStreamHelper` for an incoming live stream, `IZoomVideoSDKRTMSHelper` for real-time media streams and `IZoomVideoSDKLiveTranscriptionHelper` for live transcription. The list also names `IZoomVideoSDKCRCHelper` (CRC helper), `IZoomVideoSDKNetworkConnectionHelper` (network connection), `IZoomVideoSDKSubSessionHelper` (subsession helper) and `IZoomVideoSDKSubSessionManager` (subsession manager).